**Q: My understanding is that the nonclinical part of a drug protocol from Anthropic's clinical-trial-protocol skill carries the animal data through to a human starting dose. Correct?**

Yes. Translation to humans is one of its three topics, handled through a human equivalent dose calculation and a starting dose rationale. The Nonclinical Studies part sits in the Drug Background of the clinical-trial-protocol skill, which belongs to Anthropic's healthcare plugin.

The other two topics come before it. Preclinical efficacy covers in vitro studies, animal models and dose-response. Preclinical safety and toxicology covers acute and chronic toxicity, carcinogenicity and genotoxicity, reproductive toxicity, and the NOAEL (no-observed-adverse-effect level). The skill gives this part a target of 40 lines.